The `slack` field in the Compliance API's list of remote sessions ties a Claude Tag session to a Slack thread through its `channel_id` and `thread_id`. One thread can match several sessions, for example after someone sends `@Claude !restart`. To delete a thread's sessions, collect the `id` of every session whose `slack` field carries that thread's two values, including archived sessions, and send a delete request for each. The delete endpoint is in beta and needs the Enterprise plan with the Compliance API enabled.